**Decision guide: how a /math-proof:siege plan step ends**

Every round of /math-proof:siege, a Claude Code skill in Anthropic's math-proof plugin, has a plan step in which a judge sub-agent either concludes or writes a wave of queries for independent workers. The goal is the ledger claim tagged [GOAL]; raising it means adopting a more significant statement after it is proved; verify queries check a written proof. DIR is the run directory and r the round.

**The material fully establishes the goal and the judge is not raising it.** The judge writes `DIR/round{r}_DONE.md`, a single line saying where the goal is established, and no queries. This file appears only when the goal is fully established, and never in the same step as a raise.

**No complete proof or refutation exists yet.** The judge writes consecutively numbered files starting at `DIR/round{r}_q1.md`, at least 1 and no more than the round's cap.

**A complete written proof or refutation is in hand.** The wave drops to the required verify queries and at most 2 more. Those extras serve the final proof document: a corollary's full write-up, a proof of a lemma that was only cited, or an independent second proof.

**The judge raises the goal in that same step.** No shrinking happens. Verify queries for the proved chain are still sent, and the remaining slots, up to the cap, go to the new OPEN [GOAL] line.

**A raised goal has stalled and the judge returns to the proved one.** Only verify queries still owed under the audit rule are written, giving one audit wave and then the conclusion.

**The goal is simply hard, with no proved goal to return to.** Swapping in a weaker goal is not allowed. The proof-writing steps report the partial progress as it stands.